**Q: Voyage's HTTP API only returns embeddings as arrays of floats, doesn't it?**

Lists of floating-point numbers are the default, but they are not the only format. The request body for Voyage AI's endpoint, `https://api.voyageai.com/v1/embeddings`, accepts an optional string argument called `encoding_format`, which sets the format in which the embeddings are encoded. The embeddings guide in Anthropic's Claude Cookbooks says Voyage currently supports two options. If you leave the argument unspecified, it defaults to `None` and the embeddings are represented as lists of floating-point numbers. If you set it to `"base64"`, the embeddings are compressed to Base64 encodings.